**Hiding a background-knowledge skill from the `/` menu**

A Claude Code skill sometimes holds knowledge for Claude to draw on and is not something a person should run as a command. For that case you can reserve invocation for Claude alone. The skill then stays out of the `/` menu, and typing its slash command does not execute it. The switch is `user-invocable: false` in the YAML frontmatter of `SKILL.md`. A skill that omits the field gets the value `true`.

```yaml
---
name: domain-knowledge
description: Background on this project's domain terms
user-invocable: false
---
```